**A coworker told me GIS Cloud has an ISO certification and customers in dozens of countries. Can anyone confirm?**

Your coworker's description matches what GIS Cloud's listing in the Claude marketplace states. The listing says GIS Cloud is ISO 27001 certified and that it serves organizations in 60+ countries. Both are claims made in the listing itself, which presents GIS Cloud as an AI-native, cloud GIS platform that Claude can operate from plain-language requests. If you repeat the figures, the specific standard named is ISO 27001, and the country count is given as "60+" with no exact number.